Logging what Claude searched for during a streamed Messages API response requires reassembling the input from fragments. In an example `claude-opus-5-6` stream, seven strings arrived for the `server_tool_use` block, the content block for the web search call:

```text
""
"{\"query"
"\":"
" \"weather"
" NY"
"C to"
"day\"}"
```

Concatenated, they read `{"query": "weather NYC today"}`. The opening piece was empty and one split fell inside a word, so the input is complete once `content_block_stop` ends the block. Each string is the `partial_json` value of a `content_block_delta` event whose delta type is `input_json_delta`.